A hackathon team building a plant-care reminder app wants proof that their agent can write while a deploy is still in progress, but the pretend deploy ends too fast to show it.

They are using the Python tutorial program for async tools in Claude Managed Agents (beta, header `managed-agents-2026-04-01`), which requests a release note from a `claude-opus-5-6` agent while the `deploy` custom tool runs in the background. Its stand-in deploy sleeps for 2 seconds and can beat the draft. Changing that number to 60 gives the draft time to arrive ahead of the deploy result:

```python
def run_deploy(tool_input: dict[str, object]) -> str:
    time.sleep(60)
    if "branch" not in tool_input:
        raise ValueError("branch is required")
    return "Deployed to staging."
```

The second run needs a new session. The team creates one for the same agent with async tools turned on, puts its `sesn_` ID in `session_id`, and runs the program again.